**Decision guide: does revoking a Claude Enterprise CMEK key lock this item's search index content?**

Administrators who manage a customer-managed encryption key (CMEK) for Claude Enterprise sometimes expect revocation to reach everything that search knows about. It doesn't reach older index content. Take one item at a time through these questions.

**1. Is the item a Cowork session in the cloud?**
If so, stop here, because the session isn't indexed. That includes cloud runs of scheduled tasks. Search matches these sessions by title only.

**2. Is it a chat or project file that was added after the key took effect?**
Then it's indexed under your key. Be careful with the date: the key takes effect up to a day after you add it, so "after I added the key" and "after the key took effect" aren't always the same.

**3. Was it indexed before the key took effect, and updated since?**
Chats and project files updated after the key is in effect are indexed under your key, just like new ones.

**4. Was it indexed before the key took effect, and left untouched?**
Its index content remains under Anthropic's key, and revoking your key doesn't lock it. That state lasts until the content is updated or deleted.

| Item | Search index status |
| --- | --- |
| Chat started a month after the key took effect | Indexed under your key |
| Old project file edited after the key took effect | Indexed under your key |
| Old project file indexed earlier and never edited | Under Anthropic's key, not locked by revocation |
| Cowork session in the cloud | Not indexed, title match only |

An organization that used Claude Enterprise before adding its key can therefore have index content under both keys at once.